Three cities were to host Anthropic's developer conference in spring 2026: San Francisco, London and Tokyo. Anthropic presented this as an expansion of the event and made the plan public on March 18, 2026. The conference that was to take place in these three locations is named Code with Claude.